**Data extraction with Claude Code's Chrome integration**

Claude Code's Chrome integration connects Claude Code to your browser through the Claude in Chrome extension, and one of its uses is pulling structured data from websites. Claude navigates to the page, reads what is on it, and compiles the information into a structured format. A typical request:

```text
Go to the product listings page and extract the name, price, and
availability for each item. Save the results as a CSV file.
```

You need a direct Anthropic plan (Pro, Max, Ultra, Team, or Enterprise), a `/login` sign-in, and extension version 1.0.36 or later.